After every edit Claude makes, Jonas switches to a separate shell app, changes into the project folder, runs the tests, and switches back. Twice he has run them in the wrong folder.

The integrated terminal in the Code tab of Claude Desktop removes the app switching. Jonas selects **Terminal** or presses **Ctrl+\`** on macOS or Windows. The terminal starts in the session's working directory, so these commands see the same files Claude is editing:

```
npm test
git status
```

When he wants a second command running, he clicks **+** above the terminal to add another tab, then selects **Terminal** if a menu opens. The terminal is available in local and SSH sessions, though some WSL sessions and some SSH sessions on a Windows remote machine may not have it.